# Design note: the reach and limits of worktree isolation in Claude Code

A Claude Code session that is isolated in a git worktree runs under checks meant to keep its tool calls out of the main checkout. Those checks have a wide scope and known gaps.

## Who and what is covered

Enforcement extends to every subagent spawned from the isolated session, and subagents running in their own worktrees carry the same checks. Interactive sessions and sessions started in the background are treated alike. The checks apply to the repository you launched Claude Code from, plus the main checkout that a linked worktree is linked from.

## What the command checks look at

One check examines the working directory of Bash, PowerShell and Monitor commands. It blocks a command that would run in the main checkout, and one whose directory can't be verified as outside it. For PowerShell, this is the only check applied.

A second check reads the text of Bash and Monitor commands for git redirects into the main checkout: `git -C`, `--git-dir`, a `GIT_DIR` or `GIT_WORK_TREE` variable, or a `cd` there before running git. It blocks only what the text reveals.

## What can still get through

- Commands that write to the main checkout without git, for example `cp` or a shell redirect.
- Git run where the text doesn't show its location, for example inside a script or with a path the command works out as it runs.

Your permissions and sandboxing settings continue to apply to these commands, so those settings are what control them.